# Design note: rolling out tool changes for a Claude Sonnet 5.6 agent

**Context.** An agent on Amazon Bedrock and a second agent on the Claude API are moving from Claude Sonnet 5.5 to Claude Sonnet 5.6. Between them, three configuration items return 400 errors on the new model.

**Required changes**

| Agent | Item | Current value | Change for Claude Sonnet 5.6 |
|---|---|---|---|
| Amazon Bedrock | Computer use | `computer_20251124` tool | Adopt the `computer_toolset_20260801` toolset and update the agent loop |
| Claude API | Advisor tool (beta) | Claude Sonnet 5.5 as advisor | Name a supported advisor, for example Claude Sonnet 5.6 |
| Claude API | MCP connector server name | `localhost:8080` | Rename it, since the colon is rejected |

Claude Sonnet 5.5 accepts `computer_20251124` on Amazon Bedrock, which is why the first agent still uses it. For MCP servers, we will use short names made only of ASCII letters, digits, hyphens, and underscores, such as `local-tools`. Names of that kind need no change on Claude Sonnet 5.6. A name outside that pattern gets tested and is replaced if the API refuses it.

**Rollout constraint.** A thinking block holds the model's reasoning from an earlier turn. Whenever one is sent back, the API confirms that everything ahead of it (system prompt, tools, and messages) is the same as before. A Messages API request to Claude Sonnet 5.6 that fails this check gets a "bound to a different conversation" 400 error by default. Success on Claude Sonnet 5.5 proves nothing here, because that model might accept the same request.

**Decisions**

- Fixes that change tools apply to new conversations only.
- History retains every thinking block, including empty ones, because leaving an empty one out can fail the check.
- MCP server tool lists stay stable during a conversation, because a change in the list can also fail it.